Losing a refresh token that your product depends on is a possible side effect of a new sign-in through your Claude connector. It can happen when the connector's sign-in request to `auth.claude.com` asks for one particular scope. To obtain a refresh token under signing in with Claude, a Beta Service, ask when the person signs in from the product itself, and keep the connector's `scope` free of `offline_access`.